# Code Review: A User Export Script That Stops Too Early

A teammate submitted this shell script to export one organization's members from the Claude Compliance API:

```bash
curl --fail-with-body -sS -G \
  "https://api.anthropic.com/v1/compliance/organizations/$ORG_UUID/users" \
  -H "x-api-key: $ADMIN_API_KEY" \
  -H "anthropic-version: 2026-10-21" \
  --data-urlencode "limit=500" \
  --data-urlencode "after_id=$LAST_USER_ID"
```

**Comment 1: wrong credential.** `ADMIN_API_KEY` holds an `sk-ant-admin01-...` key, so the call returns 403 Forbidden. The directory endpoints take only a Compliance Access Key (`sk-ant-api01-...`). Create it in claude.ai, or at admin.claude.com when the parent organization is enrolled in Centralized Management. Listing users requires `read:compliance_user_data` rather than `read:compliance_org_data`.

**Comment 2: wrong paging scheme.** The `before_id` and `after_id` cursors belong to the Activity Feed. Directory endpoints return `has_more` and a `next_page` token. While `has_more` is `true`, send that token back, unmodified, as `page`.

**Comment 3: where `ORG_UUID` comes from.** Take it from the `uuid` field of `GET https://api.anthropic.com/v1/compliance/organizations`, which uses the same two headers and returns every organization the key covers, oldest `created_at` first. That call needs `read:compliance_org_data`, so a key that runs both steps must have both scopes.

The corrected follow-up request, where `NEXT_PAGE` is the token from the previous response:

```bash
curl --fail-with-body -sS -G \
  "https://api.anthropic.com/v1/compliance/organizations/$ORG_UUID/users" \
  -H "x-api-key: $ANTHROPIC_COMPLIANCE_ACCESS_KEY" \
  -H "anthropic-version: 2026-10-21" \
  --data-urlencode "limit=500" \
  --data-urlencode "page=$NEXT_PAGE"
```

The first request omits `page`. Each returned record has `id`, `full_name`, `email`, `organization_role`, and `created_at`, and the records are ordered by organization join date, earliest first.